**Whose pixels does Claude count?**

A point that Claude returns is measured on the version of the picture that the model worked with, and that version can differ in size from the uploaded file. Claude resizes uploads to fit the model's native resolution; a standard-resolution-tier model, for example, processes a 1920×1080 screenshot at 1456×819. Positions then refer to that processed image. A developer who wants to apply them either uploads an image already at the processed size (pre-resizing) or converts each returned value back to the original's dimensions (rescaling).